Large datasets with heavy metadata, such as expense records carrying receipt URLs and approval chains, are where a few extra round trips to the Claude API matter least next to the tokens saved. A Claude Cookbook tutorial from November 24, 2025 reached that judgment when comparing two approaches on `claude-sonnet-4-6`, calling the added round trips minimal and the token savings far greater. The approach it credited with those savings over traditional tool calling was Programmatic Tool Calling (PTC), where Claude's code invokes tools and processes their output in the code execution environment.